Usage and cost reports by dimension were added to the Anthropic Python SDK in version 2.2.0 (2026-10-23), and that release marked the older reports as legacy. Version 2.7.0 (2026-11-09) extended the usage and cost reports with parent organization filtering and grouping. Version 2.15.0 (2026-11-30) followed with error codes for cost report size limits.